While writing the cleanup routine for a board-game rules assistant, a developer assumed that finished agent runs would vanish on their own and left the routine empty. That assumption does not hold for Claude Managed Agents, the beta agent harness the assistant is built on.

A session, meaning one running agent instance working on a task, is a stateful resource. Its transcript persists until you delete it. The cleanup routine should therefore delete sessions through the API once they are no longer wanted. Uploaded files are deleted separately, which is also possible at any time through the API.

The same statefulness determines data retention status. Claude Managed Agents is not eligible for Zero Data Retention (ZDR). The one exception is self-hosted Managed Agents under Legacy ZDR, where the whole service runs on your own infrastructure and you store the data yourself.